**Q: I'm the Owner. The CA I just added to our Claude Enterprise MCP tunnel shows a different fingerprint from the one my engineer printed. Clear the list and start fresh?**

Don't clear the list. Revoking a certificate authority (CA) that the tunnel is using makes requests fail. Revoke only the row that you just added, and then add `ca.crt` again with **Add certificate**.

The comparison is between the full fingerprint copied from the new row and the SHA-256 fingerprint printed from the local `ca.crt`. Once they match, wait 1 minute before anyone deploys a certificate from that CA, since a new CA can take time to apply.